**What `allowManagedPermissionRulesOnly` leaves untouched in skills**

`allowManagedPermissionRulesOnly`, a managed Claude Code setting, causes the `allowed-tools` frontmatter of many skills to be ignored in v2.1.282 or later, but two kinds of skill are unaffected. Skills from managed settings keep their `allowed-tools`, and bundled skills keep theirs too. The key also leaves `disallowed-tools` alone: a skill's `disallowed-tools` frontmatter still applies while the key is set.